A backend developer named Jonas wants to create and retire his team's API keys without waiting on anyone. He asks IT which permission on his role would unlock that, assuming that one of the admin areas must include it.

None does. On the Claude Enterprise plan, custom roles can grant admin permissions, which open specific administrative areas such as Billing, Privacy, or Identity & Access to members whose role is set to "Custom." Those permissions don't cover API key management, workspace settings, or Claude Console administration. They also leave out Compliance API settings and security-key administration. All five remain available only to Owners and Primary Owners, even for members who hold admin permissions.

Jonas should send his key and workspace requests to an Owner or Primary Owner, since setting more permission areas to "Can manage" would not give him that access.